**Terminology: External Storage versus the bucket**

*I'm drawing a diagram of our EFS setup and labeled the Amazon S3 box "External Storage." A reviewer flagged it. What's wrong?*

The label is on the wrong box. Customer-owned storage in Enterprise Frontier Safeguards (EFS, beta) involves two separate things. One is the S3 bucket, which you create in your own cloud account and which holds a workspace's Sealed Safety Data. The other is the External Storage, the Admin API's name for Anthropic's record of that bucket.

Draw them apart: the bucket inside your cloud account, and the External Storage as Anthropic's record referring to it. When Admin API requests deal with an External Storage, read the term as that record, never as the bucket itself.